**Q: I get tunnel vision on long coding sessions, and honestly I think Claude sometimes does too. Does Claude Code have anything like a second pair of eyes that speaks up when one of us overlooks something?**

Yes, the feature is called "You should know". Claude Code 2.1.287 (October 1, 2026) added it as a built-in mod, meaning a plugin that modifies deeper Claude Code behavior. A side agent watches the session and flags things that you or Claude might miss. Turn it on with this command:

```
/plugin enable cc-plugin-you-should-know@builtin
```

It is for first-party sessions with telemetry on, so check both of those conditions before enabling it.